"Add a hover effect that tilts when my mouse is over it" is the kind of plain-language request a designer can type after selecting an element in an existing website design. Claude writes the code for the effect and keeps the original design's details intact, according to Anthropic's Figma case study. This way of adding interactivity is found in Figma Sites. Together with Figma Make, it makes up the pair of products where Figma integrated Claude to produce code-backed software from ideas.